Two articles about a farming method disagree, and an agricultural extension officer wonders what a research assistant built on Claude is told to do in such a case. He is evaluating the research-agent demo in Anthropic's claude-agent-sdk-demos repository on GitHub and reads the instructions behind its `/research` slash command.

The Source Quality step gives three directions. Claude is to prioritize academic papers, official docs and reputable news. It is to cross-reference claims from multiple sources, checking a statement against more than one place. And it is to note any conflicting information. For the officer's two disagreeing articles, the third direction is the relevant one: the command's wording is "Note any conflicting information", so the instruction is to record the disagreement.